Claude Code is Anthropic's tool for building life sciences software faster, as presented on the Claude for Life Science Teams page. Anthropic says it helps engineers navigate legacy scientific codebases, write robust code for GxP-regulated environments, and catch compliance issues in PR (pull request) reviews before they ship. Anthropic also says Claude Code accelerates bioinformatics pipelines and validates scientific software under GxP requirements.